Updates to Claude arrive almost weekly, according to Elli Rader, who was asked by Anthropic how a small team keeps pace with them. The answer had three parts: the team continually studies what has changed, folds the new material into training and builds, and works hard to test nearly all of it on an internal platform named Shippy. Rader gave this account as Chief Revenue Officer of Blank Metal, the AI-native engineering firm that helps enterprises take AI from pilot to production.